**I'm budgeting a half-minute promo with QuickDesign. I assume cutting between camera angles costs roughly double compared with reusing one image?**

The gap is much smaller than that, according to the QuickDesign UGC video pipeline document. For a ~36-second, 3-act promo, it estimates about 1500 credits in angle-cut style and about 1450 credits in single-ref style. Angle-cut style uses 3 Seedance 2.0 reference-to-video (R2V) calls plus 2 image edits, where nano-banana-2 edits the reference image to a new angle. Single-ref style uses the same original image for every segment, so it needs the 3 R2V calls and no image edits. Both totals are the document's approximations, and most of the spend in either style goes to the R2V calls.